`/demand-intake` receives the handoff from the `demand-received` skill when the user decides to counter-respond to an inbound demand letter with an outbound demand. Both are part of the litigation-legal plugin in Anthropic's claude-for-legal repository. The skill tells Claude to carry three items into `/demand-intake`: the counterparty, context from the triage it just completed, and the desired outcome, which is set as the response.